**Recognizing `/issuers/default/agent/...` in a token**

A value ending in `/issuers/<tenant>/agent/<agent-id>`, usually with `default` as the tenant, is the subject format that agent tokens carry after self-hosted Claude Managed Agents moves up from 0.17.0 or earlier. It appears in the `sub` claim. Some verifying services have rules that can't switch to `agent_id`. Each of those rules should cover two values: the `sub` that it matches today and the one in the new format.